A developer building a warehouse assistant wants a Claude agent to look up stock levels in the company's inventory database. The lookup function already exists in her backend, and she expects to upload it so that Anthropic can run it.

Claude Managed Agents handles this with custom tools, which are executed by your own application and not by Anthropic. She declares a tool on the agent with a name, a description and an `input_schema`. When the agent calls it, the session emits an `agent.custom_tool_use` event with the tool's inputs. If the call is permitted, her backend runs the lookup and sends back a `user.custom_tool_result` event.

The session continues once every blocking call is resolved. With async tools, the session can stay in the `running` state while her application is still working on a call.